A recipe app gets an odd reply from Claude, and the on-call developer wants to open a support ticket about that exact call. The app's logs hold only a timestamp and the user's name. The app uses Claude Platform on AWS, where Anthropic runs the models and AWS handles authentication and billing.

Each response on this platform already carries two identifiers in its headers, one for each company:

| Header | Role | When to use it |
| --- | --- | --- |
| `x-amzn-requestid` | AWS request ID, the primary one | Investigating with AWS tooling or contacting AWS support |
| `request-id` | Anthropic request ID, the secondary one | Contacting Anthropic support |

The AWS ID is the one indexed in AWS CloudTrail, so it is the value to search for there. If the app saves both headers for every call, the developer can quote `request-id` to Anthropic or `x-amzn-requestid` to AWS.